Calling Claude through the `bedrock-runtime` endpoint of Amazon Bedrock takes more than the base model ID. A prefix such as `global.` or `us.` goes in front of it, whether the base ID is dateless (Claude 4.6 generation and later) or dated (earlier models, such as `anthropic.claude-haiku-4-5-20251001-v1:0`). Adding `global.` to `anthropic.claude-opus-5-5`, for example, gives `global.anthropic.claude-opus-5-5`. The prefixed string is called an inference profile ID.